Parallel, the Claude marketplace plugin for web search, web research and web scraping, also covers two consumer tasks. Users can search flights, and they can use Shopping for price comparison. The listing attaches a condition to both: they are offered to "eligible users" rather than to everyone who adds the plugin.